Marketers who want Claude to pull analytics and run ad campaigns on Google, Meta, LinkedIn and other platforms can find a plugin for that job on the Claude marketplace. The plugin is Toffu. The marketplace entry presents it with the line "Your AI marketing teammate," and the words "and more" after the three named platforms indicate that its reach is not limited to those three.